**What's the problem with just pasting my Claude API key into a third-party tool? Everyone does it.**

Sharing an API key is indeed the usual way to pay for Claude API usage on a third-party platform. The weakness is that an API key works like a password. Anyone who has it can make requests that are billed to you, so the platform that receives your key has to keep it safe. Anthropic presents linked billing on the Claude Platform, introduced in beta on November 17, 2026, as a more secure alternative. With linked billing you link your Claude Platform organization to the third-party platform, usage is billed directly to it, and no API key changes hands.